An optimization may or may not deliver the gain that a developer expected, and objective measurement is how to check. Benchmark tests supply that measurement. Tools like Claude Code, the agentic coding tool that Anthropic offers for the terminal, can generate such tests, according to the company's article "Optimize code performance quickly," which is dated October 6, 2025.